A single skill can coordinate multiple Model Context Protocol (MCP) servers at once. A skill teaches Claude how to do a task, and each MCP server gives it access to an external system. Anthropic illustrates this in "Extending Claude's capabilities with skills and MCP servers" (December 19, 2025) with a technical competitive analysis skill, which might search Google Drive for internal research, pull competitor repos from GitHub, and gather market data via web search.